To cite a state's own framework codes instead of national proxies, Claude first has to know the state. Clues can be a lesson URL on an agency domain like tea.texas.gov, standard codes in a TEKS, SOL, OAS/PASS, MA, CA/HSS or CA/CCSS format, or the teacher saying "I teach in [state]". Claude is to scan for these ahead of any Learning Commons Knowledge Graph call and, on finding a state, add `jurisdiction="<state>"` to each `find_standard_statement` call. The procedure comes from Anthropic's `k12-lesson-differentiation` skill.